The founder of a twelve-person consultancy pays for Claude and runs her client pipeline in Salesforce. She heard that the two could now be linked and assumed her subscription was enough to get started that afternoon.

Two conditions apply to the Salesforce in Claude beta, announced on September 15, 2026. The first is the plan: the beta is on all paid plans, so her paid subscription meets it. The second is approval: the beta is for organizations that Salesforce approves through its beta sign-up. Salesforce makes that decision, and a paid Claude plan does not replace it. Her next step is to put her organization through Salesforce's beta sign-up and get approved, after which the plugin can bring her accounts, opportunities, and pipeline into Claude.